Asked to compare two cities, Claude requests two lookups at once from Wen's Ruby chatbot. Her draft runs the first, sends it back immediately and leaves the second unanswered. It also never records what Claude said.

The Ruby Model Context Protocol (MCP) client tutorial orders the history differently, because every `tool_use` (Claude's tool request) needs a matching `tool_result` (the client's answer). It executes all requested tools, appends Claude's response as an `assistant` message, then adds every result together in a single `user` message, and only then calls Claude again:

```ruby
messages << { role: "assistant", content: assistant_content(response) }
messages << { role: "user", content: tool_results }

response = chat(messages, available_tools)
```

`tool_results` is the array of `tool_result` hashes. `assistant_content` and `chat` are the tutorial's own helpers: the first converts response blocks back into request parameters, and the second calls Claude with the tools.